**Sizing the limit by what users can see**

A PHP developer at a forum-hosting company has a Claude Opus 5.6 agent that upgrades customers' plugins. She measured its longest visible replies, doubled the number, and used the result as `maxTokens`. Easy upgrades finish, but the difficult ones stop partway through a turn.

Her measurement left something out. Thinking by Claude Opus 5.6 counts toward the limit even when that thinking isn't returned to the application, so visible output understates what a turn consumes. A limit below the recommended value can cut off a long turn.

For agentic coding, the recommendation is a limit of 128,000 with a streamed response. The parameter is `max_tokens` in the Claude API, written `maxTokens` in the Java and PHP SDKs and `MaxTokens` in the C# and Go SDKs.